Timing, logging, and redaction can wrap the calls that Claude makes to a browser driver. With the beta browser toolset in Anthropic's Python and TypeScript SDKs, you get this by subclassing the driver, overriding `execute`, and invoking the parent's version between your before code and your after code. Once that override exists, every member (browser operation) counts as implemented, and the ones your driver can't handle have to be switched off in `configs`.